**Q: My onboarding script sends an invite, then looks the person up to add them to a workspace, and the lookup comes back empty. Bug?**

That's expected. An invited person appears in the Admin API's `client.beta.organization.users.list()` only after accepting the invite. While it's pending, no user exists to promote or to add to a workspace.

Filter by email and handle the empty case. With the Anthropic Python SDK (`anthropic>=1.1.0`), where `INVITE_EMAIL` is the invited address:

```python
teammate = next(iter(client.beta.organization.users.list(email=INVITE_EMAIL)), None)
if teammate is None:
    print(f"{INVITE_EMAIL} hasn't accepted yet")
else:
    teammate = client.beta.organization.users.update(teammate.id, role="developer")
```

Guard the workspace membership step the same way, and run both again once the invite is accepted. `invites.list()` shows each invite's status in the meantime.